**Q: First time letting Claude call my own functions. What do I need to learn, and is there anything asynchronous?**

Tool use in the Claude API has three basics: the schema for defining a tool, the `tool_choice` options, and handling tool results. All three are covered at `https://platform.claude.com/docs/en/agents-and-tools/tool-use/overview.md`.

Claude Platform also has async tools, with seven pages of their own in that same `tool-use` folder. They cover async tools themselves, making tool calls async, the async tool loop, handling async tool output safely, managing async tool calls, using async tools with other features, and async tool errors. Start with the three basics, then read the async pages if your application needs them.